The plugin-dev toolkit's best practices for WebSocket MCP (Model Context Protocol) servers in Claude Code plugins come as five rules. The first is to use WSS, meaning secure WebSocket, and never WS. The others are to implement heartbeat/ping-pong, handle reconnection logic, buffer messages during disconnection, and set connection timeouts. They appear in the server types reference of plugin-dev's mcp-integration skill.